An unfamiliar line keeps appearing on stderr when Aziz runs commands for his car-repair estimate tool. He set `ANTHROPIC_PROFILE=other-ws`, yet the line says that a different credential is being used.

The `ant` CLI prints that note when an environment credential wins. An `ANTHROPIC_API_KEY` or `ANTHROPIC_AUTH_TOKEN` in the environment takes precedence over the active profile and over a profile named by `ANTHROPIC_PROFILE`, and API requests then use that credential. A profile is a named, stored sign-in. In Aziz's case, an old key is exported from his `~/.bashrc`.

Clearing both variables in the current shell lets the profile apply:

```bash
unset ANTHROPIC_API_KEY ANTHROPIC_AUTH_TOKEN
ANTHROPIC_PROFILE=other-ws ant models list
```

With the latest version of `ant`, he can instead pass `--profile other-ws`, which makes requests ignore both variables unless a key or token is piped to the command.